**Q: Missed appointments in GoHighLevel. What can the Claude plugin do about them?**

The Appointment Booking for GoHighLevel plugin from MakeBox has a skill for this named `handle-no-shows`. A no-show is a customer who missed an appointment. According to its description, the skill does three things: it lists the GoHighLevel customers who missed their appointment, it notes who came and who did not, and it writes a message to rebook them. It is meant for moments when someone asks about no-shows, missed appointments or who did not come.